Test cases are due for a freight brokerage assistant, and the QA engineer needs prompts that should send it online. Guessing keywords has produced an unreliable list.

A better guide is how Claude uses the Claude API's web search tool. With the tool in the request, a supported model such as Claude Opus 5.6 searches when the answer depends on information that is current, changing or outside its training data. Four kinds of prompt fit:

- Recent events, news or announcements: "Was a port strike announced this week?"
- Current prices, rates, scores or statistics: "What is diesel selling for today?"
- Details on specific organizations, people or products that might have changed: "Who runs this carrier now?"
- Explicit requests to search: "Look up the new toll schedule."

Drawing test prompts from every group covers the situations in which the assistant is expected to run a search.